A math-proof tutor offers a "think it through" button that alters Claude's thinking settings for the next reply. After each press, the developer sees the cached conversation get reprocessed, and she wonders whether the cached tools and system prompt are at risk too.

In Claude API prompt caching, content is cached as a prefix ordered `tools` → `system` → `messages`. Changing thinking parameters always invalidates the messages cache, which explains the symptom. Whether more is lost depends on the model. On models that render the thinking configuration ahead of the tools and system prompt, the tool and system caches are invalidated as well.

To keep cache hits in a long tutoring session, she can choose the thinking parameters when the session starts and leave them unchanged. Otherwise she accepts at least a messages-cache invalidation at every change.